**Retiring the pasted introduction**

Every new Claude chat, Dev pastes the same paragraph: he is a backend engineer, his manager is Lena, he likes short answers, and he is midway through a billing migration. He wonders which of these details Claude could retain by itself.

Claude's memory covers all of them. It keeps the everyday context that helps Claude work with a person:

- role, projects and professional context
- people and places in work and life
- communication preferences and working style
- technical preferences and coding style
- project details and ongoing work

Claude saves these on its own during chats, and Dev can also say "remember this." Memory is on by default for Free, Pro, Max and Ultra plans; on Team and Enterprise plans, owners control whether it is available. Anthropic applies safeguards and conducts evaluations on memory to help keep users safe.